Every month a comic-book publisher splits its Claude API spending between the translation imprint and the kids' imprint, each of which has its own workspace. The lettering-script tool is about to drop its API key for short-lived tokens from the company's identity provider, and the developer wonders where its usage will be counted.

Under Workload Identity Federation, each federated token is scoped to one workspace and follows that workspace's usage attribution and rate limits, the same as an API key does. A token scoped to the translation workspace has its calls attributed there and is subject to that workspace's limits.

The developer only has to get the scoping right: enable the federation rule for the translation workspace alone, or, if the rule covers several workspaces, set `workspace_id` in the exchange request. The tool's service account must be a member of that workspace.